**Self-hosted runner git reads without workspace trust (Claude Code 2.1.348)**

The self-hosted runner in Claude Code 2.1.348 has breaking changes to git reads made without workspace trust. These reads skip most of a clone's filters, though not plain Git LFS, so diffs can fail or show false edits, and partial clones may need a full fetch. The reads also fail on a symlinked `.git/index` or `.git/objects` entry. They ask first in three cases: for `git ls-remote`, after a prefix like `timeout`, and on Windows.